More logging has not helped. The developer of a moving company's quote-estimation tool now prints every header and the full body of the failed Claude API sign-in, and still learns only that his Okta token was turned away with `Authentication failed`.

The response is opaque, so client-side logging cannot surface the cause. When a Workload Identity Federation (WIF) exchange, which trades the Okta JWT for an Anthropic access token, fails with `401` `authentication_error` and that message, the deny reason is shown in the Claude Console. He should open the authentication history page:

`https://platform.claude.com/keys/workload-identity?tab=history`

It is the history tab of the Workload identity page. With the deny reason in hand, he can compare his Okta settings against the federation issuer and rule. Once the problem is fixed, the exchange returns an `access_token` starting with `sk-ant-oat01-` and an `expires_in` value in seconds.